A question asked of Claude in Slack gets a sourced answer for anyone on Anthropic's accounting team, Alice Fong wrote in May 2026. She listed other accounting uses too. General ledger (GL) to subledger reconciliations and bank reconciliations come with breaks classified and first-pass reviewer commentary drafted, and flux analysis is run on all three financial statements. These were among her examples of how Anthropic's CFO organization uses Claude Cowork.